**An MCP server in `.mcp.json` that pushes no channel messages**

Adding an MCP server to `.mcp.json` won't by itself let that server push messages into a Claude Code session. Pushing events into a running session is what channels do, and each channel must be opted in by the user, session by session. That requirement holds on every plan and with either claude.ai or Console API key authentication. The opt-in for this research preview feature happens at launch with the `--channels` flag, as in `claude --channels plugin:fakechat@claude-plugins-official`.